Sending a video call's transcript on to tools that a team already uses was described by Anthropic on November 12, 2026 as something users would soon be able to do. To get there, the company said it was working with partners like Gong, Attention, Granola, Fireflies.ai, Otter and Plaud. The transcripts in question are those Claude saves through Claude Meetings.